A live preview that stops partway through a reply, while the Claude Managed Agents stream stays connected, can be the result of load shedding on the server. What has arrived is an unbroken opening stretch of the text, and nothing more will come for that event in incremental form. The complete content still shows up in the buffered `agent.message` event, which should replace the partial text. This is the best-effort limitation of event deltas, the beta feature that sends `event_start` and `event_delta` preview events.